**Q: Diligence is done and I need to write the deal up for committee. How does Claude's Private Equity plugin help?**

Use its `ic-memo` skill, where IC means investment committee. The Private Equity plugin's Claude marketplace listing says that the skill drafts a structured investment committee memo for private equity deal approval. It draws on three kinds of material, namely due diligence findings, financial analysis, and deal terms, and synthesizes them into what the listing calls a "professional IC-ready document." The listing's sample prompt for this use is "Draft an investment committee memo for our Series C investment in Acme Corp." A slash command, `/ic-memo`, also exists in the plugin for drafting an investment committee memo.